**A gateway block that never checked your cap**

A Claude apps gateway can refuse a Claude Code request without ever comparing it against your spend cap. This happens when the gateway is unable to read its own spend records, and it blocks the request in that case. Let the gateway operator know if it happens repeatedly. Claude Code shows this condition as `spend limit unavailable`.